An online hardware store generates long product guides with a Claude model that predates Claude 4.5. Its developer wraps every Claude API call in a loop that catches a validation error, lowers `max_tokens` and tries again, because those earlier models reject a request when input tokens plus `max_tokens` exceed the context window.

The `model-context-window-exceeded-2025-08-26` beta header removes the need for that loop. With the header sent, the API accepts the request, and if generation runs into the window limit, the response stops with `stop_reason: "model_context_window_exceeded"`. The code should check for that value, since the guide was cut off at the limit.

Claude 4.5 models and newer already behave this way without the header. The header does not rescue input that alone exceeds the window, which gets a 400 `invalid_request_error` ("prompt is too long") on every model.